Halfway through fixing a leaking sink in a rental flat, Kofi, a handyman, finds that he needs a different fitting. A written list of store names won't tell him at a glance where each one is, and he doesn't want to retype addresses with wet hands.

Claude on Android can display the locations that it suggests on an interactive map. Kofi asks, "Show me hardware stores within five miles on a map." He taps any location to see more details, then selects one to open it in Google Maps for navigation, with turn-by-turn directions.

Claude's Android app features, maps among them, are supported on all Claude plans. For suggestions based on where Kofi is, Claude requests location access if it isn't already granted, and members of Team or Enterprise plans can't access that location tool at this time.